**How to populate a workspace and adjust its rate limits with the Anthropic Rust SDK**

These steps use beta resources under `client.beta().organization().workspaces()` and assume that the workspace already exists. Every endpoint contains its `{workspace_id}`, and awaiting a call returns the stated type.

1. **Add a member.** Pass `MemberAddParams` to `members().add(...)`. The SDK sends `POST /v1/organizations/workspaces/{workspace_id}/members` and returns a `BetaWorkspaceMember`.
2. **Add a service account.** Pass `ServiceAccountAddParams` to `service_accounts().add(...)`. The request is `POST /v1/organizations/workspaces/{workspace_id}/service_accounts`, and the result is a `BetaServiceAccountWorkspaceMember`.
3. **Check both lists.** `members().list(MemberListParams)` sends `GET` to the members path from step 1 and returns `Page<BetaWorkspaceMember>`. `service_accounts().list(ServiceAccountListParams)` sends `GET` to the path from step 2 and returns `Page<BetaServiceAccountWorkspaceMember>`.
4. **Read the workspace's rate limits.** `rate_limits().list(RateLimitListParams)` sends `GET /v1/organizations/workspaces/{workspace_id}/rate_limits` and returns `Page<BetaWorkspaceRateLimit>`.
5. **Change one rate limit.** `rate_limits().update(RateLimitUpdateParams)` sends `POST /v1/organizations/workspaces/{workspace_id}/rate_limits/{rate_limit_id}` and returns a `BetaWorkspaceRateLimit`. The workspace rate limit resource has only `list` and `update`.

The three writing calls look like this in full:

```rust
// member_params: MemberAddParams
client.beta().organization().workspaces().members().add(member_params).await

// account_params: ServiceAccountAddParams
client.beta().organization().workspaces().service_accounts().add(account_params).await

// limit_params: RateLimitUpdateParams
client.beta().organization().workspaces().rate_limits().update(limit_params).await
```

In step 2, keep `workspaces()` before `service_accounts()`. Without it, the chain reaches the organization-level resource at `/v1/organizations/service_accounts`.